**Does everyone have to share one key on a self-hosted Claude Managed Agents server?**

*Our whole team passes around the same credential for our server. Can people use their own identities, and would that kill the existing key?*

Out of the box, a self-hosted Claude Managed Agents server accepts a single shared key, called the server API key. Single sign-on adds a second way in: each person or service can present a token issued by your OpenID Connect (OIDC) identity provider. The server looks at the groups in that token and assigns the caller a role from them.

Turning on single sign-on doesn't retire the shared key. The server API key continues to work, and it acts as an administrator credential.